**Token renewal fails for one customer**

Overnight, a helpdesk reply drafter couldn't renew credentials for one retailer. The log shows `invalid_grant`, and the background worker has stopped trying for that account.

The drafter uses Claude Platform OAuth Linked billing (beta), and this retailer's connection has a refresh token because it approved `offline_access`. For such a connection, two refresh outcomes call for linking the customer again: a refresh answered with `invalid_grant`, and a failed refresh after which you stopped refreshing that customer.

Check two things before starting: that a suspension isn't behind the failure, and that the cause isn't on your own side. Relinking interrupts billing through the connection from the unlink until the new code exchange succeeds. Once both are ruled out, unlink the retailer if its profile shows **Linked**, have it approve again with the same user profile and scope, and store the new `connection_id` and tokens.